To find the credentials of a Zoom Video SDK app, a developer opens Zoom Marketplace, goes to the Video SDK app and looks under App Credentials. Both credential values for an iOS integration are there, according to the Video SDK iOS reference of the partner-built Zoom plugin for Claude (in Anthropic's knowledge-work-plugins repository). The secret goes into `ZOOM_VIDEO_SDK_SECRET`, which is server only. The key goes into the variable that the reference requires as part of the app credential pair, `ZOOM_VIDEO_SDK_KEY`.